When a document is processed with Nutrient from Claude Desktop, where does the file come from and where does the result end up? The input is read from a folder that the user has chosen, called the sandbox directory, and the processed result is written back to a local output path. That file flow belongs to Nutrient DWS, the local Claude Desktop extension for document processing with Nutrient, according to its Claude marketplace page.